**Q: I assumed the Claude Code analytics dashboard would tell me how much review activity we have from Code Review and what it costs. I can't find it there. Am I missing a tab?**

You're looking in the wrong dashboard. Code Review has its own dashboard, and that is where review activity and spend are reported. It is separate from the two Claude Code analytics dashboards. The one at claude.ai/analytics/claude-code, for Claude for Teams and Claude for Enterprise plans, offers usage metrics, contribution metrics, a leaderboard and data export. The one at platform.claude.com/claude-code, for API customers on the Claude Console, offers usage metrics, spend tracking and team insights. For anything about Code Review activity or spend, open the Code Review dashboard.